**Unfamiliar wording? Check whether Attest was available**

Suppose the text of a comment warning in claude.ai matches no quotation you know, perhaps because it is in another language. Recall whether you could click **Attest**. If you could, and the warning came only afterward with no earlier sign on the attestation, the Security posture page is reporting a comment that it no longer shows for your organization. If the button was unavailable and the warning was already on the attestation and in the dialog box, it is the "couldn't be loaded" message.